The testing strategy in the Canopy build plan, from Anthropic's archived riv2025-long-horizon-coding-agent-demo repository, has six parts. Unit tests cover the filter parser, date utilities and calculations. Component tests check key UI components with Testing Library. Integration tests run full workflows with Cypress or Playwright, and each integration test scenario is also tested manually. Cross-browser testing spans Chrome, Firefox, Safari and Edge. API integration tests verify data persistence via Lambda/DynamoDB.